**Getting a blueprint before building a feature**

An implementation blueprint for a new feature draws on several kinds of work: analyzing the patterns in the codebase, making architecture decisions, designing components, laying out an implementation roadmap, and working out data flow and build sequence. Those are the stated focus areas of the agent that designs feature architectures in Anthropic's Feature Development Plugin, the plugin behind the `/feature-dev` command. That agent is named `code-architect`.